Where does the beta flag go? A developer building a ski resort's trip-advice bot on Amazon Bedrock's `bedrock-runtime` wants Claude to condense long planning chats on command, and the examples she started from pass a beta header.

The feature is on-demand compaction, in which a request with the `compaction` parameter returns a summary block that replaces earlier messages. On Amazon Bedrock (bedrock-runtime) it is in beta and available through the InvokeModel API. There the beta, `compact-2026-09-04`, is sent in the request body.

The models supported on `bedrock-runtime` are Claude Fable 5.2, 5.1 and 5; Claude Mythos 5.2 and 5.1; Claude Opus 5.6, 5.5, 5, 4.8, 4.7 and 4.6; Claude Sonnet 5.6, 5.5, 5 and 4.6; and Claude Haiku 5.5. Her bot can use any of them, provided it calls InvokeModel.